**Q: I've written plenty of shell hooks elsewhere. In Claude Code, how does a PreToolUse hook report its verdict, and what are the possible values?**

The hook, which fires before a tool call, prints JSON and exits zero. The key field is `permissionDecision`, and it normally takes one of three values:

- `allow` lets the call through.
- `deny` stops the call.
- `ask` hands the decision back to the user.

A fourth value, `defer`, exists but is rarely needed. It applies only to non-interactive `-p` runs, where a calling process pauses the tool and resumes it later. The field sits inside a `hookSpecificOutput` object alongside `"hookEventName": "PreToolUse"`. Note that a denial expressed in JSON still exits zero, since that is the exit code on which Claude Code parses JSON from standard out.